**Proactive agents: the case of Claude Duet**

A proactive agent picks up work without waiting to be asked. Anthropic's Claude Duet, a standalone app for work that runs on Claude Opus 5.5 by default, is one such agent. Throughout the day it looks at connected tools like email and calendar and acts on what it finds. It might propose a time for the next client call, build a slide deck the user has been putting off, or prototype a website update from a meeting transcript. Drafts can be teed up in the apps the person already uses, while the decision about what gets sent remains with that person.

Anthropic explained its reasons when it took the product out of research preview on December 10, 2026. Much of a workday, the company said, goes into keeping track of what is happening, updating documents, and communicating across different apps. Senior executives often have staff to help with this, whereas most people handle it themselves. Claude Duet was built to be a partner in that work.

Two design choices support the role. The agent has its own computer and browser in the cloud, which lets it continue while the user is away. Communication runs through one ongoing conversation, as it would with a teammate, and the user can hand over objectives instead of straightforward tasks.

One customer used the same staffing comparison. Curtis Salinas, Harvey's Head of Business Technology, said: "Claude Duet is the closest thing I've had to a chief of staff who never clocks out." He added: "The time savings are nice, but the real change is coverage. I can follow far more of the business than one person could and still know what's moving."